`content[0].text` is an unreliable way to read a Claude Fable 5.2 Messages API response. On Claude Opus 4.8, a request without a `thinking` field runs with thinking off. On Claude Fable 5.2 the same request runs with adaptive thinking, in which the model determines when and how much to think, and `thinking` blocks can precede the `text` blocks. Select blocks by `type` instead of by position, as in this Python example, where `content` is the response's list of content blocks:

```python
answer = "".join(b.text for b in content if b.type == "text")
```